**Reading versus changing: assigning roles in a nightly batch pipeline**

Claude Models on Google Cloud (Anthropic managed) separates identities that read workspace resources from identities that change them. A nightly pipeline with two service accounts shows where that line falls.

The first account, `batch-runner`, counts tokens, manages files and creates batches. Managing batches, files, skills and Claude Managed Agents resources all falls under creating and changing workspace resources, as do sending messages and counting tokens. The predefined role `roles/claude.user` (Claude User) is the smallest that allows this work. `roles/claude.admin` allows it as well, because it includes everything Claude User does.

The second account, `status-board`, only lists resources and fetches their details. `roles/claude.viewer` (Claude Viewer) fits: it holds every `get` and `list` permission on workspace resources and is read-only. If the board later needed to send a message, count tokens or change a batch, Claude Viewer would no longer be enough.

Both grants are made on the Google Cloud project:

```bash
gcloud projects add-iam-policy-binding my-project-id \
  --member="serviceAccount:batch-runner@my-project-id.iam.gserviceaccount.com" \
  --role="roles/claude.user"

gcloud projects add-iam-policy-binding my-project-id \
  --member="serviceAccount:status-board@my-project-id.iam.gserviceaccount.com" \
  --role="roles/claude.viewer"
```

Substitute your own project ID and service account addresses. After the first command, `batch-runner` can call Claude Models on Google Cloud (Anthropic managed) and manage the pipeline's resources. After the second, `status-board` can read those resources without being able to alter them. A new grant can take a moment to apply.